**What the Carrefour plugin lets a user ask**

The Carrefour plugin for Claude, according to its French-language marketplace listing, takes requests of three kinds: a recipe idea, an upcoming event, or a full grocery shop. The listing's wording is "Une idée de recette, un événement à venir, le plein de courses… demandez à Claude, Carrefour vous répond !" ("ask Claude, Carrefour answers you"). It goes on to say that the user's idea is turned into a shopping cart.